Ngozi, an analyst at a subscription business, joined customers to two other tables and got far more rows than she expected. She asks what habits would keep her joins and subqueries sound. The `/write-query` skill in Anthropic's Data Analyst plugin gives Claude four rules here. For subqueries with large result sets, prefer `EXISTS` over `IN`. Use the appropriate JOIN type, which means not using LEFT JOIN when INNER JOIN is correct. Avoid correlated subqueries (ones that refer back to the outer query) when a JOIN or a window function works. Be mindful of exploding joins, which the skill identifies as many-to-many. That last rule names the pattern Ngozi should check for in her inflated result. All four sit among the skill's performance practices for writing a query.